**Two names for one setting in Claude Desktop managed configuration**

An administrator can deliver Claude Desktop's managed configuration in two forms. The MDM key name is for plist or registry deployment through device management, and the JSON shape is for a local file or bootstrap remote configuration. The configuration changelog gives both forms and groups keys by the release in which they first shipped. The two names can differ, so each JSON path has to be looked up and not guessed from the MDM key.

Release v20.24353.0 (2027-01-05) and release v20.12914.0 (2026-12-31) added these keys:

| MDM key | JSON path | Purpose | Release |
| - | - | - | - |
| `inferenceTokenWindowPeriod` | `tokenLimits.windowPeriod` | When the token cap resets: `hours` or `monthly` | v20.24353.0 |
| `defaultModel` | `models.defaultModel` | Default model | v20.24353.0 |
| `usageLimitRequestUrl` | `appearance.usageLimitRequestUrl` | Usage request link | v20.24353.0 |
| `organizationHelpContact` | `appearance.helpContact` | Internal help contact, with `name` and `email` | v20.24353.0 |
| `mcpFileMentionsEnabled` | `mcp.fileMentionsEnabled` | Lets members add files with @ | v20.12914.0 |
| `builtinBrowserDataImportEnabled` | `builtinBrowser.dataImportEnabled` | Import cookies from other browsers | v20.12914.0 |

The two keys from v20.12914.0 are booleans. In their JSON form, the MDM prefix (`mcp`, `builtinBrowser`) became the parent object and dropped out of the field name. `organizationHelpContact` changed differently and became `helpContact` inside `appearance`.

Three more keys from v20.24353.0 kept their names unchanged and went under `workspace`. `skillScanningAllowedFingerprints` is an array of strings that allows skills and plugins that failed the security scan. `projectMessagingEnabled` is a boolean that allows projects to message each other, and the boolean `allowManagedHooksOnly` allows managed hooks only.